**The Certificates list on an MCP tunnel's page**

**Certificates**, on the page for a Claude Enterprise MCP tunnel, is where an Owner looks up the SHA-256 fingerprint of your `ca.crt` to confirm that the certificate authority (CA) is active. Do this ahead of the OpenSSL check of a server certificate, which compares only local files. Skip it only if you added the CA earlier in the same task. A CA that was never added needs adding, and one that was revoked or expired needs replacing.